**Setting the default model for new Code sessions**

To decide which model a new Code session starts with in Claude Desktop on 3P (third-party), an administrator puts that model at the top of the configured model list. Whatever entry comes first is the default, and the whole list fills the model picker that users see in Code. The configuration key holding this list is `inferenceModels`, one of the keys that takes effect on every Code session.